**A default beta header that blocks browsing**

An HTTP client that adds `fine-grained-tool-streaming-2025-05-14` to all requests will get `invalid_request_error` as soon as browsing is declared in `tools`. Removing the header isn't enough if the entry also sets `strict: true`, supplies `input_examples`, or lists a code execution caller in `allowed_callers`. None of these is supported on client toolsets, whose calls run in your application, and the Claude API's browser use tool is one. The plain entry is valid:

```json
{ "type": "browser_toolset_20260801" }
```